The `termination-review` skill in Anthropic's employment-legal plugin (claude-for-legal repository) states two limits on its legal output. First, it does not state release or jurisdiction rules from memory, since "every rule is researched and cited at the time of review." Second, it does not guarantee that no lawsuit will follow. What it claims is narrower: "It reduces the risk by catching the obvious problems."